The developer of an insurance-claim intake tool has a shell script that pings a chat channel whenever an agent seems idle, and it misfires constantly. What she wants is a message when something needs her attention.

Her agents run on a self-hosted Claude Managed Agents server, where risk detection can send that message by email. It writes in two cases: when it pauses an agent, and when a daily check finds new high-risk sessions. The mail leaves through an SMTP server, meaning an outgoing mail server, that she connects herself.

She lists the SMTP host, sender address and recipients under `mail` in the settings file, supplies any password as `CMA_MAIL__PASSWORD`, and restarts the server. Email is set up once, on the server, before risk detection is turned on, and the server's release must include risk detection.